**Claude apps gateway belongs on a private network**

Claude apps gateway, the self-hosted service between Claude Code clients and a model provider, has to be deployed on a private network. Place it behind an internal load balancer or a VPN, and give it a hostname that resolves to private IPs only. Claude Code's `/login` command refuses a gateway on a public address, because a trusted gateway can push settings that run commands on developer machines. An exception exists for organizations whose internal network uses public IPv4 space they own, which can be declared.